An engineering firm has an agent that migrates a large legacy codebase over many dependent steps. It began on Claude Opus 5.5, the newest Opus in Anthropic's cost measurements, at default effort. The team raised effort, the setting that trades cost against intelligence, from `medium` to `high` and then `xhigh`, and its evals (its own scored test tasks) still miss the target.

This is the case for Claude Fable 5.2, the frontier model. It is the choice for demanding reasoning and long-horizon agentic work, and for workloads where evals on the newest Opus at higher effort still fall short. The migration agent meets both descriptions.

Claude Fable 5.2 has data retention requirements, so the team checks those first. It then runs the same evals on Fable 5.2 and compares pass rate and cost per completed migration task with the Opus 5.5 runs.